**Q: One of my eval workers has been stuck on a streaming Claude API call for ages. I have an idle timeout, so why didn't it trigger?**

An idle timeout, or inactivity timer, fires only when nothing arrives on the connection. A hung streaming connection can keep emitting keepalives indefinitely, so the stream looks alive, the timer never expires, and the worker slot stays occupied.

The fix is a hard wall-clock ceiling per case that ignores stream liveness altogether. Measure the total time since the case started and end the attempt when the limit is reached, no matter what the connection is still sending. Only a ceiling on total case time reclaims the slot in this situation. Record the ended attempt as a timeout in your `errors.jsonl` error file, and don't score it as a zero.